`status: "running"` on a call's first `tool_result` block is what makes that custom tool call async on the Claude Messages API. Claude keeps working, and you send another `tool_result` block for the same call later. If the response contained other tool calls, answer them in the same message, as usual. The tool's definition stays unchanged, but `tools` must also include the wait tool:

```json
{ "type": "wait_20261101", "name": "wait" }
```